Owen is building a dashboard client that keeps receiving updates from a server over a long period. He assumed that anything open this long must be a property of the connection, so he stores the listening settings in a per-connection table.

The Model Context Protocol (MCP), specification 2026-07-28, models it differently. A long-lived request such as `subscriptions/listen` is still request/response. What sets it apart is that the response is an open stream of notifications, which are one-way messages that receive no reply. The state belongs to the request, and the connection underneath doesn't own it.

This fits MCP's stateless design, in which unrelated requests may share a transport. Owen should move the settings out of the connection table and track them per `subscriptions/listen` request.